**Q: Defining an agent in Claude Managed Agents. Where does the `thinking` config go?**

It has no place in the agent definition, because an agent in Claude Managed Agents has no `thinking` field. Thinking is the reasoning Claude does before it answers, and Managed Agents configures it for you.

This differs from the Claude Messages API, where a request can carry a `thinking` field with a `type` such as `"adaptive"`, `"disabled"` or `"enabled"`, depending on what the model accepts. When you move a workload from the Messages API to Managed Agents, leave that object behind. The platform picks adaptive thinking, in which Claude determines whether and how much to think. Claude 4.5 models are the exception and get extended thinking with a fixed budget.